The hookify plugin in Anthropic's claude-plugins-official repository has three helper commands alongside its main `/hookify` command, which creates rules that watch for unwanted behaviors.

```
/hookify:list
/hookify:configure
/hookify:help
```

`/hookify:list` lists all rules. `/hookify:configure` opens an interactive interface for enabling or disabling rules that already exist. `/hookify:help` shows help for the plugin.